**An `m365` entry in `managedMcpServers` with three blocked tools**

The `m365` entry below configures the remote Microsoft 365 connector for Claude Desktop on 3P. Its `toolPolicy` blocks three of the write tools: sending mail, creating events, and uploading SharePoint files.

```json
{
  "name": "m365",
  "url": "https://microsoft365.mcp.claude.com/mcp",
  "transport": "http",
  "oauth": {
    "clientId": "APPLICATION_CLIENT_ID_FROM_STEP_2",
    "tenantId": "DIRECTORY_TENANT_ID",
    "scope": "api://07c030f6-5743-41b7-ba00-0a6e85f37c17/access_as_user offline_access"
  },
  "toolPolicy": {
    "outlook_send_mail": "blocked",
    "outlook_create_event": "blocked",
    "sharepoint_upload_file": "blocked"
  }
}
```

Replace the `clientId` placeholder with the client ID of the app registration created in your own Microsoft Entra tenant, and the `tenantId` placeholder with your Directory (tenant) ID. Other write tools are not blocked by this example, and the scopes approved in Entra don't change.